A wedding planner's alert for urgent client mail also goes off for promotions with "urgent" in the subject. The developer reviewing it finds that the script does all its work first and checks the sender last.

The script is a listener in the Claude Agent SDK email-agent demo (anthropics/claude-agent-sdk-demos), a TypeScript file whose `handler` function runs on an email event. The demo's best practices for handler logic address both problems: filter early with early returns to avoid unnecessary work, use precise filters to avoid false positives, keep the logic fast (under 1 second), and test handlers thoroughly, especially their filtering logic.

```typescript
if (!email.from.includes("client@example.com")) return;

const subject = email.subject.toLowerCase();
if (!subject.includes("urgent") && !subject.includes("asap")) return;
```

With these lines at the top of the handler, promotions exit at the sender check. The developer then tests matching and non-matching emails.